**Enabled the member, wrote a `confirm`, and uploads still fail**

A developer switches on `file_upload` in the toolset's `configs`, supplies the required `confirm` approval callable, and finds that Claude's uploads are still refused. This is expected in the browser toolset, a beta feature of the Python and TypeScript SDKs. Any upload identifying its file by path or by document ID is turned down while the toolset lacks a file policy. The missing constructor option is `file_policy` in Python, spelled `filePolicy` in TypeScript.